**How to put a Claude Code session in Manual mode**

If you want to answer permission prompts yourself, check what your session starts in. With Claude Code v2.1.283 or later, interactive terminal and VS Code sessions have auto mode as their built-in starting permission mode, which means a classifier model reviews actions rather than you. On older versions, that built-in start applies only to Pro, Max, Ultra, and Team plans.

**1. Choose the mode at launch.** Manual mode's config value is `default`, and the CLI also takes `manual` as an alias wherever you type the value. These two commands are equivalent:

```bash
claude --permission-mode default
claude --permission-mode manual
```

The alias works as a settings value too:

```
"defaultMode": "manual"
```

**2. Or switch a session that is already running.** There is no need to restart, since the permission mode, which sets what Claude may do without asking first, can change at any point. Press Shift+Tab in the CLI, use the mode indicator in VS Code, or use the mode selector in Desktop.

**3. Know what to expect.** Claude Code now stops before most file edits, shell commands, and network access. On your computer, reading files inside your working directories and actions such as starting a subagent continue without a prompt.

**4. Adjust individual tools with rules.** A mode is a broad setting. To pre-approve one tool that you trust or to block one that you don't, layer permission rules over the mode.

Keep in mind when you switch that writes to protected paths are handled separately: every permission mode has its own rule for them.